**Q: I lead quality at a drug developer and want to know what should be settled before anyone touches an AI pilot. What does Anthropic's life sciences roadmap say?**

Metrics and written guardrails both come before launch. The 90-day pilot roadmap in Anthropic's Enterprise AI Transformation Guide for Life Sciences advises that in Days 1–30, teams agree on the adoption, efficiency, quality and satisfaction measures they will track weekly, and capture a baseline so improvement is measurable. Teams also document access controls, review requirements and escalation paths. Putting those guardrails in writing lets compliance and quality teams sign off before the first user logs in.